**Browser says I'm signed in, but Claude Desktop asks again right away**

*So frustrating! The login page succeeds, I switch back to Claude Desktop, and it wants me to sign in all over again. We use a bootstrap server for config. Is the identity provider broken?*

The likelier culprit is your bootstrap server's reply: it probably answered with `401` or `403`, and the status code tells you what to fix.

A `401` points at the token's audience, its `aud` claim. The scope that Claude Desktop requests has to produce a token with an audience that your server validates, so compare the two. A `403` is an authorization result instead: the user authenticated successfully but doesn't belong to the group or role that is entitled to the configuration.